**Briefing: Claude Desktop admin controls in Organization settings**

Anthropic announced in the claude.com changelog that organization Owners can now set the most-used Claude Desktop settings from Organization settings. Three points define the change.

**Who and where.** The announcement names Owners as the role that sets these values, and it names Organization settings as the place where they are set. It covers the most-used Claude Desktop settings, which is a narrower claim than covering every Desktop setting.

**How the settings are applied.** No device management push is needed. A device management push is the delivery of a configuration to computers through an organization's device management tooling. An Owner who sets one of these Desktop settings from Organization settings does so without that step.

**Folder limits.** The same controls let Owners limit which workspace folders people can use with Claude. An Owner can therefore restrict the folders available for work with Claude from the place where the Desktop settings are managed.

**Availability.** Anthropic states the condition in one sentence: "Managing Desktop settings is in beta on Claude Enterprise." Both the beta status and the plan matter when an organization decides whether the controls apply to it.

**A related changelog item.** Anthropic separately listed a new page in Organization settings, also in beta, that shows each control's current value, the recommended value where there is one, and where to change it.